Two minutes is roughly what a supervising attorney needs to get a law school clinic's commands usable. In that time Claude collects practice area(s), jurisdiction and supervision style, and tags every remaining field in the configuration `[DEFAULT]`. Client-letter format, IRAC scaffolding and deadline cadence run on working defaults, and Claude tells the attorney that output which feels off usually means a default should be tuned. This is the quick start path of the cold-start-interview skill in the legal-clinic plugin, from Anthropic's claude-for-legal GitHub repository.